**Long conversations that compact sooner than before**

An administrator supports analysts who use the Claude tab in Claude Desktop through a third-party provider. Several of them, working on very long research conversations with Sonnet 5.5, report that auto-compact, the automatic condensing of a long conversation, starts earlier than it used to.

A default changed. The Claude Code 2.1.352 release (December 17, 2026) moved auto-compact in Claude Desktop's Claude tab on third-party providers to a 500K window on Sonnet 5.5 and Haiku 5.5. The window had been 1M.

Admins can set `autoCompactWindow` to change it, so the adjustment is hers to make if the analysts need a different window. The change named only those two models, that tab and third-party providers.